A market-research app shows its approval dialog only after it hears that the whole session has gone idle. Since the developer began using async tools, some approval requests never appear on screen, and the agent seems busy with other work while one call sits unanswered.

This matches how Claude Managed Agents treats async tools. Ordinarily, a call under the `always_ask` permission policy makes the session emit `session.status_idle` with `stop_reason.type: requires_action` and pause. With async tools, only the call that asks for confirmation waits, and `session.status_idle` might not come.

The idle event is therefore an unreliable trigger for the dialog. The app can instead watch tool-use events such as `agent.tool_use` and `agent.mcp_tool_use` for `evaluated_permission` equal to `"ask"`. It then answers with a `user.tool_confirmation` event whose `tool_use_id` is that event's `sevt_...` ID.